A bowling league's score-lookup developer rearranged his project folders and now has to rewrite the volume lines for the proxy container. He remembers the filename on his disk but not where it belongs inside the container.

The reference Docker Compose file for MCP tunnels on Claude Platform (research preview), in its programmatic-access form, gives the `mcp-proxy` service two mounts:

```yaml
mcp-proxy:
  volumes:
    - ./config/mcp-proxy.yaml:/etc/mcp-gateway/config.yaml:ro
    - ./data:/data:ro
```

The names differ on each side. On the host the file is `./config/mcp-proxy.yaml`; in the container it appears as `/etc/mcp-gateway/config.yaml`. That file holds settings such as `tunnel_domain` and `routes`, the map from subdomain to upstream MCP server URL. The second mount exposes `./data` at `/data`, where the configuration's `tls` paths `/data/tls.crt` and `/data/tls.key` point. Both lines end in `:ro`, so the proxy sees them read-only.